# How to run a custom tool with the Python Claude Agent SDK

A custom tool is wrapped in an in-process MCP server, which runs inside your application. Calling the tool then takes two steps: give the server to `query`, and pre-approve the tool's calls.

1. Pass the server through `mcp_servers` (the TypeScript SDK calls it `mcpServers`).
2. Put the tool's fully qualified name in `allowed_tools` (`allowedTools` in TypeScript).

The fully qualified name has the form `mcp__{server_name}__{tool_name}`. The server part is the key you chose in `mcp_servers`, so `get_temperature` under the key `weather` becomes `mcp__weather__get_temperature`. Write `_` in place of characters such as `.` or spaces in that key.

The handler below returns placeholder text.

```python
import asyncio
from claude_agent_sdk import tool, create_sdk_mcp_server
from claude_agent_sdk import query, ClaudeAgentOptions, ResultMessage


@tool(
    "get_temperature",
    "Get the current temperature at a location",
    {"latitude": float, "longitude": float},
)
async def get_temperature(args):
    return {"content": [{"type": "text", "text": "..."}]}


weather_server = create_sdk_mcp_server(
    name="weather", version="1.0.0", tools=[get_temperature]
)


async def main():
    options = ClaudeAgentOptions(
        mcp_servers={"weather": weather_server},
        allowed_tools=["mcp__weather__get_temperature"],
    )
    async for message in query(
        prompt="What's the temperature in San Francisco?",
        options=options,
    ):
        if isinstance(message, ResultMessage) and message.subtype == "success":
            print(message.result)


asyncio.run(main())
```

The loop prints `message.result` only for a `ResultMessage` whose subtype is `"success"`.

Keep the tool, the server and the `query` call together in `weather.py`. With uv, start it with `uv run weather.py`. With pip, first activate the virtual environment where the SDK is installed, then run `python weather.py`. The TypeScript counterpart, `weather.ts`, runs with `npx tsx weather.ts`.